Snowflake CoWork is a natural language analytics tool powered by Claude. A user asks a business question in plain English, and CoWork answers it from the organization's governed data. Snowflake's listing on the Claude Marketplace describes these answers as accurate and states that every response is grounded in Snowflake's semantic layer. CoWork is one of three Claude-powered Snowflake products, with Snowflake CoCo and Cortex Agents.